**Three places to end a sign-in connection, compared**

Sign in with Claude (a Beta Service, subject to change) records a lasting link between an app and a user's Claude account as a sign-in connection. It can be ended from the app's code, from the Claude Console, or on claude.ai, and each route needs something different.

| Route | Who acts | What it needs |
| --- | --- | --- |
| Revocation endpoint | The app | The user's newest refresh token, client ID, client authentication |
| Claude Console | A person with the Admin role | The Connection ID |
| claude.ai | The user | **Settings > Account** |

**The endpoint reports what it ended.** A successful request to `https://auth.claude.com/v1/oauth/revoke` returns a body like this:

```json
{
  "revoked_connection_ids": ["ocon_01HV9Z"]
}
```

When `revoked_connection_ids` is empty, nothing was unlinked. The connection might already be gone, or the token might fall outside the sign-in revocation rules. If the link could still be active, move to one of the other two routes.

**The Console works by ID.** The app's **User events** tab covers sign-ins from the last 28 days and displays a **Connection ID** for each one that has a connection. For sign-ins with the `openid` scope, **Identity** shows the `sub` from the ID token claims. Find the user's `sub`, copy their most recent Connection ID, locate the matching row on the **Overview** tab, select **Unlink** from its menu, and confirm. A user whose last sign-in is older than 28 days has no sign-in listed on that tab.

**claude.ai is the fallback.** When the ID can't be found, ask the user to unlink the app under **External apps you signed in to with Claude**.

No route offers an undo. Linking again requires a new sign-in with offline access approved.